After a legacy module is rewritten with the code-modernization plugin, a written record explains where each behavior went and what changed on purpose. A table traces every behavior from its legacy file and lines to its target file and lines. Intentional deviations appear with their reasons, as does anything left behind, such as dead code or unreachable branches. The record also carries the number of executed cases, the outcome of the canary (a deliberate break that should turn tests red) and follow-ups for whichever dependent module comes next. Step 4 of `modernize-transform` puts all this in `modernized/$system/$module/TRANSFORMATION_NOTES.md`.